To see which videos are in a MegaScenes library, or to view the account and its credit balance, a user can turn to the same Claude marketplace plugin that merges library videos into a single MP4 file. That plugin is Video Merger. Listing library videos and showing the account and credit balance are its additional functions, offered alongside the merging that gives it its name.